**Decision guide: what Claude's voice mode offers on your plan and device**

Voice mode is spoken conversation with Claude in the Claude apps. What you can do in it depends on the plan, the device and the model.

**You want to talk with Claude.** Any plan works: Free, Pro, Max, Ultra, Team or Enterprise. Use Claude Mobile on iOS or Android, Claude Desktop or the web, and prefer the phone when you have a choice, because voice mode is built to work best there. An Apple Watch is another way to talk with Claude. Voice conversations draw on your plan's regular usage limits.

**You want Claude to check mail, calendars or messages.** Voice mode can use web search and tools you have connected, such as Gmail, Google Calendar, Google Docs and Slack. They behave as in text chat and follow plan rules: Free allows one connected tool, and paid plans allow more. Some results can't be shown on screen, and calling several tools at once can add a short delay.

**You want Claude to make or update a document, presentation or spreadsheet while you keep talking.** This is called giving Claude a task, and it requires Pro, Max, Ultra or Team. Free and Enterprise don't include it. Tasks work on Claude Mobile, Claude Desktop, the web and CarPlay, but not in Claude for Apple Watch.

**You want a particular model.** Voice mode can use the same Claude models as text chat, within what your plan offers. It begins with the model you last used in text chat, for example Sonnet, Opus or Haiku, and moves automatically to that model's latest generation. Claude Fable is not currently available in voice mode.